**The "No" value and organizations with HIPAA readiness**

"No" in one of Anthropic's feature eligibility columns means the Claude API feature isn't eligible under that column's arrangement. For an organization with HIPAA readiness enabled, a "No" for HIPAA means protected health information (PHI) must stay out of the feature. The API may reject the request with a `400` error like this one:

```json
{
  "type": "error",
  "error": {
    "type": "invalid_request_error",
    "message": "The requested features are not available for HIPAA-configured organizations: code_execution."
  }
}
```

Don't depend on that rejection, though. Unless the table's Details column says otherwise, the API can't be relied on to block the feature.